**LlamaIndex `Settings` in the multi-document agents recipe**

`Settings`, imported from `llama_index.core`, holds the LlamaIndex configuration in the Claude Cookbook recipe "Multi-document agents" (published March 2, 2024). The Python notebook assigns three values to it:

```python
from llama_index.core import Settings

Settings.llm = llm
Settings.embed_model = embed_model
Settings.chunk_size = 512
```

Here `llm` is the Claude Opus 5.5 object created earlier in the notebook, `embed_model` is the Hugging Face embedding model `BAAI/bge-base-en-v1.5`, and the chunk size is 512.